**Code review: how an SDK-driven agent launches the hill-climbing runner**

The change under review drives `/claude-api hillclimb`, the loop that edits a Claude-powered app and re-runs a fixed eval each round, from an SDK session that stays open. A full eval takes about 70 minutes. The submitted launch step:

```
Spawn an Agent subagent that runs the eval command
  Bash call, run_in_background: true
  (no timeout)
```

**Comment 1: remove the subagent.** The main session should start the eval command itself. Wrapping it in an `Agent` is not part of this loop, whose only subagent is the analyzer. The analyzer can be spawned while the runner works.

**Comment 2: set a timeout.** Without `timeout`, a background command may be stopped after 30 minutes, less than half of this eval. Pick a value that covers the run; the normal upper limit is 7200000 ms. Should the runner be stopped at its limit, launch the same command again and it resumes.

**Comment 3: backgrounding is right here, with a caveat.** The session stays open, so `run_in_background: true` is correct. If anyone ports this to a one-shot `-p` invocation, the eval has to move to the foreground, since background work is stopped when that run ends.

**Comment 4: get the command allowed first.** Some rounds will run with nobody watching, and a permission prompt would stall them. Show the user the exact runner command and ask them to allow it for the session. Keep the entry to that one command, because whatever it executes runs under their standing approval.

Revised launch step:

```
Main session: one Bash call running the eval command
  run_in_background: true
  timeout: 7200000
```